A trust boundary is the line between parties or workloads that should not trust one another. In Claude Managed Agents self-hosted sandboxes, where tools execute in containers you operate, the rule for running untrusted code is one workspace plus one environment per trust boundary. Setting up this separation is the operator's responsibility. Each environment has its own work queue, and an `ANTHROPIC_ENVIRONMENT_KEY` is scoped to one such queue.